**Q: Someone on a call mentioned "SEP-994." What is that?**

SEP-994 is a Model Context Protocol (MCP) proposal titled "Shared Communication Practices/Guidelines." Its type is Process, meaning it concerns how the MCP community works. It was created on 2025-07-17 by @localden, has no sponsor, and is tied to pull request #1002 in the modelcontextprotocol repository.

The document lays out the communication strategy and framework for the MCP community in three parts: which channels are official for contributor communication, guidelines for how to use each of those channels, and the processes for documenting decisions. If you want to know where MCP contributors are supposed to talk and how project decisions get recorded, SEP-994 is the proposal that defined it.